**Batch discount on Claude Sonnet 5.5: input only, or output too?**

Both sides are discounted. Sending Claude Sonnet 5.5 requests through the Batch API takes 50% off input and 50% off output. The base input price of $2 per million tokens becomes $1, and the base output price of $10 per million tokens becomes $5.

Output-heavy work shows the effect well. A job with 2 million input tokens and 4 million output tokens costs $4 plus $40, or $44, at Claude Sonnet 5.5's base rates. The same token counts through the Batch API cost $2 plus $20, or $22.